`POST /v1/messages/batches`, the Claude API's beta Create a Message Batch endpoint, accepts a JSON body with a `requests` array. Each entry pairs a `custom_id`, which must be unique within the batch, with `params`, the Messages API creation parameters for that one request. This curl command creates a batch holding a single request to `claude-opus-5-5`:

```bash
curl https://api.anthropic.com/v1/messages/batches \
    -H 'Content-Type: application/json' \
    -H 'anthropic-version: 2026-10-21' \
    -H "Authorization: Bearer $ANTHROPIC_API_KEY" \
    -d '{
          "requests": [
            {
              "custom_id": "my-custom-id-1",
              "params": {
                "max_tokens": 1024,
                "messages": [
                  {
                    "content": "Hello, world",
                    "role": "user"
                  }
                ],
                "model": "claude-opus-5-5"
              }
            }
          ]
        }'
```